**Q: How does a review-proposals session end? I'm curious what I see after the last playbook proposal and what becomes of the list.**

Two things happen at the end, in a set order. Once all proposals are resolved, the `review-proposals` skill of the `commercial-legal` plugin (in Anthropic's GitHub repository anthropics/claude-for-legal) tells Claude to show a summary of what changed. After that summary, Claude is to archive the proposals file, the file of pending playbook updates from the playbook-monitor agent that the skill works from. Both steps are tied to the condition that every proposal has been resolved, so they follow the attorney's decision on the last proposal.